**Which requests call for QuickDesign's subtitle step?**

Four kinds, according to the auto-subtitle reference of the quickdesign skill in the anthropics/claude-plugins-community repository. It says to add subtitles in post-production, meaning after the video has been generated, whenever the user wants any of these:

- burned-in captions on a UGC (user-generated content) reel, or on TikTok or Reels content
- karaoke-style highlights that move word by word
- multi-language transcription with custom font or color styling
- a text overlay that matches the spoken audio

In each case the tool is the QuickDesign CLI command `quickdesign video subtitle`, which transcribes the video's real audio and renders the captions onto it.